**What effort level should I start with after switching Claude models?**

*Coding agent. No idea what to pick.*

The starting point depends on the target model, and `/claude-api migrate` will suggest one. That subcommand belongs to the `claude-api` skill bundled with Claude Code, and one part of its migration is effort calibration: recommending an initial value for the `output_config.effort` request parameter.

For coding and agentic use cases on Claude Opus 4.8 and Claude Opus 4.7, the recommendation is `xhigh`. On Claude Opus 5, it is `high`, which is that model's default. So a coding agent moving to Claude Opus 4.8 would begin at `xhigh`.